An investment banker dreads opening a generated workbook in front of a client and finding broken cells. For standalone .xlsx files, the dcf-model skill in Anthropic's financial-services repository has a mandatory recalculation step before Claude delivers a discounted cash flow (DCF) model. Claude is told to run:

```
python recalc.py model.xlsx 30
```

Claude then reads the `status` value in the output. When `status` is `"errors_found"`, it checks `error_summary` and reads the skill's TROUBLESHOOTING.md file for debugging guidance. It fixes the errors and runs `recalc.py` again, repeating until `status` is `"success"`, which means zero formula errors. Spot checks of individual formulas and delivery come after that point. When Claude works inside Excel through Office JS, the skill says no separate recalculation step is needed, because Excel calculates natively.